A crossword generator asks Claude for clue lists as JSON, sending the same schema with every puzzle. A new teammate, noticing that the API compiles schemas, asks which pieces of each request stick around afterward.

For structured outputs on the Claude API, the feature behind those schema-shaped replies, eligibility for zero data retention (ZDR) is qualified. The prompts that the generator sends and the outputs that Claude returns are not stored. Only the JSON schema is cached, for up to 24 hours since it was last used, so a schema in daily use keeps restarting that window. If the team later adds a dictionary lookup tool with `strict: true`, the same terms cover it, because strict tool use runs on the same grammar pipeline. Restrictions apply to Covered Models.